One morning the developer of a language-tutoring service opens the Claude Console and finds that the list of testers has disappeared from his app. He wonders whether their links went with it. They didn't: this is what approval looks like for a Linked billing app in Claude Platform OAuth (beta), the kind of app that bills Claude requests to customers' linked organizations.

Once Anthropic approves, the app is live and the OAuth apps page shows **Active**, meaning any eligible customer can link. The **Who can link** setting now reads **Any Claude user**, the **Test users** list is hidden, and connections that test users made remain in place.

The other possible result is **Not approved**. Had the tutoring app received it, the developer couldn't simply try once more, because the owner can't publish the app again after that result.